A `404` error can come back when a system tries to read or set a cost label on a claude.ai project that exists and whose ID is correct. One cause to check is the project's protection. In the Admin API for project tags, a beta feature for eligible Claude Enterprise organizations that classifies usage and cost by labels on projects, `404` is the response to requests for a project protected with trusted devices.